**Q: Reviewing a colleague's Claude eval hill-climb, I see that some `vN/change.md` files cite traces and one doesn't come from an analyzer at all. Was a step skipped?**

Not necessarily, because the file has two legitimate origins. Usually a round begins with the analyzer, a subagent that reads train-split transcripts and proposes a change. Its short rationale, citing the specific traces that motivate the change, is saved as `vN/change.md`. When the next change is already clear, the analyzer is skipped and the file is written directly. That applies when the user named a specific fix, or when the previous round's result points straight at one. Check whether that round fits one of those two cases.